A person in a chat app types a question, then adds a follow-up line before Claude has replied, leaving two adjacent messages with the same role. Before October 8, 2024, forwarding that sequence to Claude produced an error. On that date the Claude Messages API started merging same-role neighbors, whether `user` or `assistant`, into one message. The update also removed the rule that the input had to begin with a `user` message.